After a team handover, an administrator tries to attach a new bucket to a long-running Workspace. The bucket is tied to a different user profile from the earlier one, and the request fails. She asks whether detaching the old bucket will help.

It depends on what the old storage was for. In the Claude API's beta External Storage feature (buckets in the organization's own cloud account), `storage_profile_still_required` (HTTP 400) means the storage is bound to a different user profile from either:

- storage the Workspace has attached, or
- active or draining storage the Workspace once had for safeguards data.

If the conflicting storage is used by the Workspace only for transcripts, detaching it clears the error. If it is safeguards storage, detaching doesn't clear the error, and she has to use a new Workspace instead.